Test requests that reach an AI security server at most roughly once a minute, with no user request behind them, come from Anthropic checking whether the server is healthy again. They begin 3 minutes after a Claude Enterprise organization's Inference hooks circuit breaker trips and run while settings stay untouched. Even a deny is enough: a valid verdict of either kind restores enforcement, while anything else leaves the trip in place and the checks continuing. This is how the breaker's automatic recovery works.